Dashes, names and blank lines are how a coworking-space developer currently marks the sample conversations in his Python prompt, and even he loses track of where one ends and who is speaking. Anthropic's Claude customer support example, an insurance chatbot on Claude Opus 5.6, offers a layout to copy. Its `EXAMPLES` string starts with the line "Here are a few examples of how you can interact with customers:". Each exchange then sits inside numbered tags, from `<example 1>...</example 1>` through `<example 5>...</example 5>`. Within the tags, `H:` introduces what the customer says and `A:` introduces the assistant's reply. With the coworking space's content, the first exchange looks like this, and the rest follow under the next numbers:

```python
EXAMPLES = """
Here are a few examples of how you can interact with customers:

<example 1>
H: Can I book a meeting room for tomorrow?

A: Yes! What time would you like, and for how many people?
</example 1>
"""
```